# Worked example: creating a Python data-analysis environment with the Claude API

An environment in the Claude API is a named resource whose `config` is either `cloud` (Anthropic Cloud) or `self_hosted`. The beta Create Environment endpoint, `POST /v1/environments`, makes a new one. This example builds a cloud environment that has pandas and numpy installed and uses limited networking.

```bash
curl https://api.anthropic.com/v1/environments \
    -H 'Content-Type: application/json' \
    -H 'anthropic-version: 2026-10-21' \
    -H 'anthropic-beta: managed-agents-2026-04-01' \
    -H "Authorization: Bearer $ANTHROPIC_API_KEY" \
    -d '{
          "name": "python-data-analysis",
          "config": {
            "type": "cloud",
            "networking": {
              "type": "limited",
              "allow_package_managers": true,
              "allowed_hosts": [
                "api.example.com"
              ]
            },
            "packages": {
              "pip": [
                "pandas",
                "numpy"
              ]
            }
          },
          "description": "Python environment with data-analysis packages."
        }'
```

Four headers go with the call: the JSON content type, the API version `2026-10-21`, the beta value `managed-agents-2026-04-01`, and the API key as a bearer token in `Authorization`.

One line of the body depends on another. Because `packages` are specified and networking is `limited`, `allow_package_managers` has to be `true`. The `allowed_hosts` array names domains that the container can reach, here `api.example.com`.

Success is HTTP 200 with an environment object. It has `"type": "environment"` and an `id` beginning with `env_`, such as `env_011CZkZ9X2dpNyB7HsEFoRfW`. The object also holds `name`, `description`, `config`, `metadata`, `created_at`, `updated_at` and `archived_at`, and it may include `scope`.

The sample response for this request fills in values that the body never mentioned. No metadata was sent, and `metadata` comes back as `{}`. No scope was sent, and `scope` comes back as `"organization"`. The environment has not been archived, so `archived_at` is `null`, and `created_at` and `updated_at` both read `2026-03-15T10:00:00Z`.